`memory_store_id` and `memory_id` are the two path parameters of the beta Update a Memory endpoint in the Claude API on Amazon Bedrock. Both are strings. `memory_store_id` identifies the memory store that holds the memory and has the form `memstore_...`. `memory_id` identifies the memory being updated and has the form `mem_...`. They fill the two placeholders in the route:

```
POST /anthropic/v1/memory_stores/{memory_store_id}/memories/{memory_id}
```